A developer who starts a search for speedups and steps away returns to an unmodified Claude API project plus a set of patch files. The patches cover each change that was tried, along with the code used for timing. The experiments took place in a duplicate of the project under a temporary directory already writable by the session, and no new branch was used. This is how the claude-api skill's `/claude-api latency-optimize` subcommand operates when the user is absent.